Two developers of a knitting-pattern helper disagree. The app runs on Claude Fable 5.1 and rewrites an earlier message whenever a user switches yarn weight. One expects the Claude API to reject such requests, and the other expects them to go through.

Either can happen. Claude Fable 5.1 has preserved thinking, so requests that send thinking blocks back get a prefix check, which fails if `system`, `tools`, or an earlier message changed after a block was produced. Four models are marked "Possible 400 error": Claude Fable 5.1, Claude Opus 5.5, Claude Sonnet 5.5, and Claude Haiku 5.5. With `prefix_mismatch_behavior` unset, the API either rejects a failing request with a 400 error or returns no error.

The helper should handle both cases, set the beta `prefix_mismatch_behavior` option, or state the new yarn weight in a message at the end instead of rewriting history.